**`prune_tool_results`: client-side pruning in Python**

`prune_tool_results` is the Claude Cookbook's helper for trimming Claude API agent loops on the client. It deep-copies the messages array, finds each `"tool_result"` block in user messages whose content is a list, and replaces the block's `content` with the output of a caller-supplied `summarize` function.

```python
import copy

def prune_tool_results(messages, summarize):
    """Replace each tool_result payload with the caller's own summary of it"""
    pruned = copy.deepcopy(messages)
    for m in pruned:
        if m["role"] == "user" and isinstance(m["content"], list):
            for block in m["content"]:
                if block.get("type") == "tool_result":
                    block["content"] = summarize(block["content"])
    return pruned
```

On models with a preserved thinking check, also drop the thinking blocks after the edited result, or the request can be rejected.